**Q: Strict tools, Claude Messages API, Python. Got `schema_enforcement_failed`, but the tool call in `content` looks fine to me. Execute it anyway?**

Don't. That stop reason means the output doesn't match your schema, and the correct handling has two parts: discard the response, and run none of its tool calls, however plausible one appears. The value is rare. It applies to structured outputs and strict tool use, and models later than Claude 5.5 can return it. Gate execution on `stop_reason` so such a response never reaches your tool code:

```python
if response.stop_reason == "schema_enforcement_failed":
    tool_results = None  # discard the response and run nothing
elif response.stop_reason == "tool_use":
    tool_results = execute_tools(response.content)
```

Here `execute_tools` stands for your own function that runs the tools Claude called.